Before launch, the author of an astronomy club newsletter generator wants to predict which sites each helper agent can read. The main agent and its helpers each carry site lists, and she has been guessing that the helper's list replaces the main one.

Nothing is replaced. In a multiagent session on Claude Managed Agents (beta, header `managed-agents-2026-04-01`), the lists on `web_search` and `web_fetch` combine by two rules:

| Setting | Rule |
| --- | --- |
| `allowed_domains` | A host is reachable only if every list covers it. |
| `blocked_domains` | The lists add together. |

Suppose the session's agent allows `example.com` and `example.org`, and a helper allows `example.org` and `example.net`. The helper reaches `example.org` only. If instead the session's agent blocks `example.com` and the helper blocks `example.net`, the helper is kept from both. A single tool entry still takes one kind of list, never both.